Several model changes in a row, with no request sent between them, leave Claude with guidance for just one model: the one the session ended up on. Claude Code drops the hook output tied to the intermediate models and passes along only what belongs to the final switch's target. This is how Claude Code delivers output from `PostModelSwitch` hooks, the event that fires after the session's model changes and that requires version 2.1.251 or later.